**Q: My runbook says step one, "Allow for your organization", is the moment Inference hooks go live. A reviewer flagged that line. Who's right?**

Your reviewer is. In Claude Enterprise, **Allow for your organization** unlocks the Inference hooks settings page and always forces **Enforce verdicts** to off. No inspection begins from that switch alone. This holds even for a configuration that had enforcement on earlier: it stays uninspected until someone turns **Enforce verdicts** back on.

A new configuration has one more gate. Until you save an endpoint, meaning the URL of the AI security server that returns allow or deny verdicts, **Enforce verdicts** remains off and carries a **Requires endpoint** badge. Rewrite the runbook so that go-live is the step where **Enforce verdicts** is switched on, after the endpoint is saved.